A podcast production tool keeps its tool definitions in a config file, where each name is prefixed with its server to avoid mix-ups. The developer now wants to reuse that file to fix the tool list Claude receives. This is tool list pinning (beta) in the MCP connector, which connects the Messages API to remote Model Context Protocol servers, and it needs the `mcp-client-2026-09-15` or `mcp-client-2026-11-21` beta header.

The prefixes have to go. Each entry in the `tools` array of an `mcp_toolset` carries three things: `name` just as the server lists it, with no server name attached, then `description` and `input_schema`. For a server called `example-mcp`, an entry looks like this:

```json
{
  "name": "echo",
  "description": "Returns the text it receives.",
  "input_schema": {
    "type": "object",
    "properties": { "text": { "type": "string" } },
    "required": ["text"]
  }
}
```

The server is named separately, in the toolset's `mcp_server_name` field.